**Reading, changing or archiving one service account**

To look up one service account in the Claude API, send `GET /v1/organizations/service_accounts/{service_account_id}`, the call named Get Service Account. Modifying the account uses the identical path with `POST` and is called Update Service Account. Archiving adds a suffix: `POST /v1/organizations/service_accounts/{service_account_id}/archive` is Archive Service Account. An Admin API key will not work for any of them. The caller has to present an `org:admin`-scoped OAuth access token, obtained from `ant auth login --scope org:admin` or from a workload identity federation rule.